# Timing and batching of results for async tools on the Claude API

Async tools let an application answer a slow call to a custom tool at once with a *running result* (`"status": "running"`) and deliver the real output afterwards as *late results*. They need a model that supports them and the wait tool declared in `tools`.

A late result is a `tool_result` block that reuses the `tool_use_id` of the original call and travels in the application's next `user` message. In this message, the first block answers Claude's `wait` call and the second closes out a test run. The second block omits `status` because a final result doesn't need one:

```json
{
  "role": "user",
  "content": [
    { "type": "tool_result", "tool_use_id": "toolu_02", "content": "A result arrived." },
    { "type": "tool_result", "tool_use_id": "toolu_01", "content": "227 passed, 1 failed: test_login" }
  ]
}
```

Three rules control when and how much output goes out.

**Claude must respond between two results for the same call.** Output that becomes ready while a request is in flight waits for the message that follows that request's response. Splitting the results across two back-to-back `user` messages doesn't help, since the API merges consecutive `user` messages.

**Each message holds one result per call.** When several late outputs have piled up, they become a single block that takes the newest output's `status`, with line breaks between the pieces of text. A late output is never joined to the call's first running result.

**The final result is the last word.** Anything the tool produces after it is discarded.

Inside the message, every `tool_result` block comes ahead of any text. The blocks have no required order among themselves, so the two above could be swapped.